# How to Run Phase 1 of a Data Pack Build

Phase 1 of the datapack-builder skill, named Document Processing and Data Extraction, gathers the material for an investment committee Excel workbook. The skill belongs to the Investment Banking plugin in Anthropic's financial-services GitHub repository and gives Claude five steps.

**Step 1.1: Analyze source data.** Open the available inputs, which may be uploaded documents, a web search for public filings, or data from an MCP (Model Context Protocol) server. Review how the data is structured and find the financial statements, typically 3-5 years of history. Identify management projections if they are included, note the fiscal year end date, and flag any data quality issue immediately.

**Step 1.2: Extract financial statements.** Pull the historical income statement data, the balance sheet snapshots (year-end or quarter-end) and the cash flow statement. Add management projections if available. Record all page references so that each figure can be traced.

**Step 1.3: Extract operating metrics.** Identify the non-financial KPIs (key performance indicators) relevant to the industry, then capture unit economics, customer, location and capacity data, and growth metrics and trends.

**Step 1.4: Extract market and industry data.** Collect competitive positioning information, market size and growth rates, industry benchmarks and peer comparisons.

**Step 1.5: Note key context.** Write down the transaction structure and its rationale, the background of the management team, the investment highlights given in the input materials, and the risk factors and considerations. Any gaps or inconsistencies in the data are recorded at this step as well.